**How do I cut off Claude's link to my QuickBooks, and where can I read what Intuit does with my data?**

You can disconnect Intuit QuickBooks in Claude at any time, and you choose what to share with Claude. To disconnect:

1. Go to Plugins at claude.ai/plugins.
2. Find "Intuit QuickBooks."
3. Click the "..." button.
4. Click "Disconnect."

Details on how Intuit handles your data are in Intuit's privacy statement at https://www.intuit.com/privacy/statement/.